How concentrated a company's business is in its top 10 customers is one question about customer segments, alongside which industries it serves, how customers are distributed geographically, and whether they are enterprises, small and medium-sized businesses (SMB) or consumers. Revenue streams get their own questions: what is sold, who pays, typical deal sizes, and whether pricing is by subscription, transaction, license or another model. Both sets belong to Step 2 (Business Model Analysis) of company research in the initiating-coverage skill, published in Anthropic's GitHub repository anthropics/financial-services.